**I connected GitHub to Claude Code cloud sessions, and now I'm wondering: is my GitHub token sitting on that VM where some script could grab it?**

In Anthropic-hosted Claude Code cloud sessions, your GitHub credentials never enter the session's virtual machine (VM). They are stored encrypted on Anthropic's servers.

What the VM holds is a short-lived credential scoped to that one session. When the session talks to GitHub, the traffic passes through an Anthropic proxy, and the proxy attaches the GitHub credential on the server side. The session gets working GitHub access while the credential itself stays outside the machine where commands run.

Self-hosted environments are different: there, sessions run on your organization's infrastructure, and git credentials are your deployment's responsibility.